A hobbyist programmer who coaches a moot team wrote a small quiz page with a fixed list of objections. It can't judge what a student types, and it is equally hard for a beginner and for the team captain.

He can instead ask Claude to build a debate practice artifact, an interactive tool in which a person defends arguments against a challenging opponent. The artifact uses Claude's API for three jobs: it generates counterarguments in real time, it evaluates the user's responses, and it adapts the difficulty based on how the user performs. Those are the abilities his static page lacked. He gives Claude the topic, asks for an interactive simulator with feedback after each round, and allows the request that appears the first time the artifact uses Claude.